A full disk, or an inherited environment variable that switched session saving off, could cause Claude Code to lose transcripts without telling the user. Version 2.1.217 addressed this on July 21, 2026. From that release, Claude Code showed a warning when transcript writes were failing and when session saving was disabled by such a variable.